**Letting staff ask Claude to reserve equipment**

Priya runs IT for an architecture firm. The firm has an internal API for reserving plotters and survey gear, and colleagues keep asking whether they could tell Claude "get me the laser level for Thursday" instead. She wants to know her options before writing any code.

Claude can reach a company's own system or internal API in three ways. The first is direct API calls, made by an app the firm builds with the Claude API. The second is a command line tool (CLI), which Claude Code runs. The third is an MCP server, built on the Model Context Protocol, an open-source standard.

Priya should choose by finding out where her colleagues use Claude: chat in the Claude app, Claude Code, one custom app, or several of these.